**Q: I'm new to Zoom chatbots. To show a photo in a message, I assume I use a block with type "image", the way the Unsplash sample does?**

That isn't what Zoom's unsplash-chatbot sample does. It places an item with `"type": "attachments"` in `content.body`. The item sets `img_url` to `imageData.urls.regular` and `resource_url` to `imageData.links.html`, and its `information` object carries a title (the image's description) and a description crediting the photographer. The message head reads "Image Results". The Zoom plugin's Team Chat samples reference shows the pattern like this:

```javascript
{
  "content": {
    "head": { "text": "Image Results" },
    "body": [
      {
        "type": "attachments",
        "img_url": imageData.urls.regular,
        "resource_url": imageData.links.html,
        "information": {
          "title": { "text": imageData.description },
          "description": { "text": `Photo by ${imageData.user.name}` }
        }
      }
    ]
  }
}
```